Project MCP servers in Claude Code are the ones tied to a project's `.mcp.json` file, and their approvals were changed in version 2.1.323 to match the server's exact name. An approval entry that was written in another spelling doesn't count as a match, so Claude Code asks for approval again.